**Q: I just joined a team that uses Anthropic's platform, and I'd like to pull a roster of everyone in our organization from a script. Is there an endpoint for that, or do I have to look people up one at a time?**

You don't need to fetch them individually. The List Users endpoint in Anthropic's organization API lists the organization's members. It is a GET request to the collection path, with no user ID in it:

```
GET /v1/organizations/users
```

Looking people up one at a time is the job of a different endpoint, Get User, which adds a `{user_id}` segment to that path. For a roster of the organization's members, List Users is the call to make.